**Give me the bird's-eye view: which SDK calls, in which order, take a Claude batch from start to finish in TypeScript?**

Three calls from `@anthropic-ai/sdk` cover the lifecycle of a Message Batch: submit with `create`, poll with `retrieve` until `processing_status` is `"ended"`, then read the outcomes with `results`. The batch's `id`, returned by `create`, links the steps.

```typescript
import Anthropic from "@anthropic-ai/sdk";

const client = new Anthropic();

const messageBatch = await client.messages.batches.create({
  requests: [
    {
      custom_id: "request-1",
      params: {
        model: "claude-opus-5-6",
        max_tokens: 16000,
        messages: [{ role: "user", content: "Describe how tides work" }],
      },
    },
  ],
});

while (true) {
  const batch = await client.messages.batches.retrieve(messageBatch.id);
  if (batch.processing_status === "ended") break;
  await new Promise((resolve) => setTimeout(resolve, 60_000));
}

for await (const result of await client.messages.batches.results(messageBatch.id)) {
  console.log(result.custom_id, result.result.type);
}
```

Most batches end within 1 hour, but processing can take up to 24 hours.